The Get Federation Issuer endpoint of the Claude API (`GET /v1/organizations/federation_issuers/{federation_issuer_id}`, beta) has a strict authentication rule: the caller must present an OAuth access token that carries the `org:admin` scope. An Admin API key is not accepted as a substitute. The rule applies whenever an organization reads back a federation issuer, which is its record of a registered external OIDC identity provider.